**`computer_20251124` on Claude Fable 5.2**

`computer_20251124` is a computer use tool type that Claude Fable 5 accepts with its beta header. On Claude Fable 5.2, a `tools` entry of this type returns a 400 error on every platform except Amazon Bedrock. The replacement is the `computer_toolset_20260801` toolset:

```text
computer_20251124          # Before
computer_toolset_20260801  # After
```

Declaring the toolset is one of two steps, because the application's agent loop also has to be updated for it.